**Can't find Branch or Worktree anywhere. Claude Desktop Code tab, new session, prompt box centered in the window.**

Open the **Runs on** menu, the second control under the centered prompt box, and look at the bottom. The **Branch** option and the **Worktree** switch sit there rather than in the folder menu.

They appear under a condition with two parts: you selected one folder, and that folder is a local Git repository. If the bottom of the menu shows neither control, check what you picked in the folder menu, the first control under the prompt box, and confirm it is a single local Git repository.